# How to ship an update to a plugin listed in the Claude directory

A plugin that is already live in the Claude directory is maintained from the developer portal where it was first submitted, claude.ai/directory/manage. Changing the plugin's files does not call for a new submission to Anthropic, and the same holds for the tools of a listed MCP server. A plugin release follows these steps.

1. **Make the changes** to the plugin's files in your repository.
2. **Raise `version` if you use it.** When `plugin.json` sets `version`, increase it for every release. Installed copies rely on that value to tell that an update exists.
3. **Push to the tracked branch or tag.** The directory tracks a branch or tag for each listed plugin, and a push there is what starts the update.
4. **Let the checks run.** The directory picks up the new commit and puts it through the same validation and security scan that your first submission went through.
5. **Read the result in the portal.** It appears as a new version on the plugin's page.

## If the new version is not published

Two outcomes can stop a version short of publication: it can fail to pass the checks, or it can be held for a reviewer. Neither one removes your listing. The directory goes on serving the last published version until a newer one is published, so people continue to get the release that was live before your push. After a failed version, correct the files and push to the tracked branch or tag again.